**If production transcripts are too sensitive for the repo and fetching them by ID at run time isn't workable, what's left?**

Two routes remain for a Claude app eval whose production data holds PII or is under a retention policy.

In the first, the app's owner pulls a sample and anonymizes it themselves, then hands over the cleaned version.

In the second, each real input is rewritten as a synthetic one. The rewrite keeps the shape and the difficulty of the original and replaces the content that identifies anyone. This route has a required step: show the rewrites to the app's owner for review before any of them are used in the eval.